# Glossary: administrative controls added to Claude Platform on November 5, 2026

All three capabilities below were released in beta on November 5, 2026. They differ in the kind of organization they serve and in where they are used.

**IP allowlist (Claude Console).** An organization-level list of permitted network addresses, set up in the Claude Console. Requests to covered services from any address missing from the list were refused, which narrows the places a leaked API key can be used. Entries could be IPv4 addresses, IPv6 addresses, or CIDR ranges, with a ceiling of 1,000 per organization. The protection applied to covered services only.

**Security posture data (Compliance API).** Information for Claude Enterprise organizations, delivered in two ways. The Activity Feed recorded changes to attestations on the **Security posture** page in claude.ai **Organization settings**. A separate endpoint returned the organization's current results:

```
GET /v1/compliance/organizations/{organization_id}/security_posture
```

The feed shows what changed, and the endpoint shows the present state.

**Sign out everywhere (Admin API).** A request that signed a member of a Claude Enterprise (claude.ai) organization out of Claude everywhere. It was not a removal: the person remained a member and was able to sign in again. The request used a beta header, and some things were not ended by it.

**Quick lookup**

| Term | Surface | Organization |
|---|---|---|
| IP allowlist | Claude Console | Set up per organization in the Console |
| Security posture data | Compliance API | Claude Enterprise |
| Sign out everywhere | Admin API | Claude Enterprise (claude.ai) |